Compile errors pile up for a developer writing a log-analysis agent in Go. She is configuring the Claude API to drop old tool output from long sessions, and she wrote all three settings in the same style, assigning a simple struct with a `Value` to each one.

The three fields have different shapes. Clearing old tool results is a context editing beta (`context-management-2025-06-27`), configured in the Anthropic Go SDK with `BetaClearToolUses20250919EditParam`. `Keep` and `ClearAtLeast` are plain structs, of types `BetaToolUsesKeepParam` and `BetaInputTokensClearAtLeastParam`. `Trigger` is a union, `BetaClearToolUses20250919EditTriggerUnionParam`, which is set by filling in a variant field such as `OfInputTokens` with a pointer.

```go
edit := &anthropic.BetaClearToolUses20250919EditParam{
    Trigger: anthropic.BetaClearToolUses20250919EditTriggerUnionParam{
        OfInputTokens: &anthropic.BetaInputTokensTriggerParam{Value: 30000},
    },
    Keep:         anthropic.BetaToolUsesKeepParam{Value: 3},
    ClearAtLeast: anthropic.BetaInputTokensClearAtLeastParam{Value: 5000},
}
```

With these example values in place, she adds `{OfClearToolUses20250919: edit}` to `ContextManagement.Edits` and calls `client.Beta.Messages.New`.